**`disableEssentialTelemetry`: breaking change in Claude Desktop v18.19841.1**

`disableEssentialTelemetry` is the managed configuration key under which Claude Desktop v18.19841.1 (2026-12-01) listed a breaking change to the destination of crash and error reports. With that release the reports began going to `claude.ai` in place of Sentry. As a result, a block on the Sentry hosts stopped preventing them from being sent. The change is tied to the version: earlier Claude Desktop versions still use the Sentry hosts.